**Q: What surprises teams most after moving to Claude Fable 5?**

Turn length is one of the largest shifts teams encounter. Claude Fable 5 takes longer turns by default. On a hard task, one request can run for many minutes at higher effort settings. Effort is the primary control for balancing intelligence, latency, and cost on this model. Long turns are especially likely when the task involves gathering context, building something, and then verifying its own work. Autonomous runs go further and can extend for hours.

A request that takes many minutes on a demanding task is therefore within normal behavior for Claude Fable 5. If tasks complete but take longer than necessary, reduce the effort level.